**Blocking requests when spend can't be checked**

An organization may want no inference to pass through its Claude apps gateway while developer spend caps can't be verified. By default the gateway lets requests proceed if Postgres is down or the spend query times out, so this has to be turned on. With it on, developers receive a `429 billing_error` whose message is `spend limit unavailable`, without any period, reset time, or `retry-after` header. The setting that produces this fail-closed behavior is `enforcement.fail_closed_on_error: true`.